**First time using session budgets. My session is at its cap, but the idle event says `requires_action` and I expected `budget_reached`. What now?**

A call is waiting on you, and that takes precedence in the idle event. In Claude Managed Agents with async tools (beta), you can answer it: the script then continues or the server ends it, and `budget_reached` arrives once no script remains open. The server also ends some scripts on its own at the budget. Messages work differently from answers. A new one to the primary thread gets a 400 error, and one that the API accepted just before the cap stays waiting at least until you raise the budget or remove it.